For every action in a marina's Java berth-booking assistant, the developer keeps three things by hand: a JSON file describing the arguments, a string constant for the name, and a parser. They drift apart with each change.

The Java SDK's beta tool runner needs none of them. A `BetaRunnableTool` is built from an input class plus a function, and the SDK works out the JSON schema, the input parsing and the tool name from that class. The name is the class name in snake case, so `CheckBerth` is presented as `check_berth`.

```java
@JsonClassDescription("Check whether a berth is free")
static class CheckBerth {
    @JsonPropertyDescription("Berth number")
    public String berth;
}

BetaRunnableTool checkBerth = BetaRunnableTool.of(
    CheckBerth.class,
    input -> BetaToolResultBlockParam.Content.ofString(input.berth + " is free"));
```

The SDK also marks the tool `strict: true`, so strict tool use is on without any extra setting. Because the name comes from the class, renaming the class renames the tool.